A debate practice app on `claude-haiku-5-5` has a shared request builder that always sends `{"type": "clear_thinking_20251015"}` as a placeholder, on the assumption that an entry with no settings changes nothing. The developer expects all of Claude's earlier reasoning to be retained across rounds.

The assumption is wrong. That entry enables thinking block clearing, a strategy of the Claude API's context editing beta (header `context-management-2025-06-27`), and the two cases differ. A request that omits the strategy gets the per-model default; Claude Haiku 5.5 and later keep all prior thinking. A request that includes the strategy without `keep` gets `{"type": "thinking_turns", "value": 1}` on every model, even one whose default keeps everything.

To retain all thinking blocks, the developer can remove the entry or state the intent explicitly in the Python call:

```python
context_management={
    "edits": [{"type": "clear_thinking_20251015", "keep": "all"}]
},
```